The team behind a 3D-printing service has one helper that builds every tool reply for its print-shop agent on `claude-opus-5-6`. The helper always writes `"is_error": false` on success. A slicing job takes minutes, so the developer adds `"status": "running"` to that reply to let Claude keep working.

That combination isn't allowed. On the Claude Messages API, async tools mark a call as unfinished through the `status` field of a `tool_result` block, and one block can't have both `status` and `is_error`. The values make no difference: `is_error: false` counts too.

The helper should write only one of the two fields. When it sets `status`, it omits `is_error` and reports errors with `status: "failed"`, which means the same as `is_error: true`. The JSON block becomes:

```json
{ "type": "tool_result", "tool_use_id": "toolu_01", "status": "running", "content": "Slicing is still running. Job ID: slice-311." }
```